**Q: `helm history` lists one failed revision for our brand-new Claude Enterprise MCP tunnel. I'm nervous about uninstalling because I was told never to lose the Secret. What's safe?**

A: Check the history first:

```bash
helm history mcp-tunnel -n mcp-tunnel
```

If the first install failed and the output shows only a failed revision 1, uninstall the release:

```bash
helm uninstall mcp-tunnel -n mcp-tunnel
```

That command keeps the `mcp-tunnel` Secret, which can hold a certificate authority (CA) already on the tunnel. Then install the chart again.

Uninstalling is for this case alone. After a failed upgrade, or in any other case, leave the release installed. Substitute your install name for `mcp-tunnel` if you chose a different one.